Avoiding duplicate actions in a Zoom Meeting SDK app for iOS is the reason to keep callback, promise and event handlers idempotent, so that a repeated call changes nothing more. Two other practices sit beside it: giving reconnect and waiting-room transitions explicit handling, and tying meeting/session state changes to the identity and role of the participant. All three belong to the event/state handling check of the Meeting SDK iOS 5-Minute Preflight Runbook, found in the partner-built Zoom plugin for Claude.